**Handling 429s in an eval without wrecking the run**

*When my eval gets a 429 from the Claude API, I just retry immediately in a loop until it works. Simple. Any reason to change that?*

Yes. A zero-delay retry loop multiplies cost invisibly while you're rate limited, and it can turn one transient 429 into a torn-down batch. For 429 and overloaded errors, do three things:

1. Back off with jitter, meaning a randomized wait between tries.
2. Cap the number of attempts.
3. Record the retry count with the attempt.

The third step makes attempts run versus attempts scored visible in your eval data, so the bill isn't the only place where the difference shows up.